**Q: No Homebrew on this MacBook and I'd prefer to keep it that way. Am I stuck if I want Claude's `ant` CLI?**

You aren't. Homebrew is one route on macOS, and an install script fetched with curl is another:

```bash
curl -fsSL https://platform.claude.com/install/ant.sh | sh
```

That same command also installs `ant` on Linux and inside Windows Subsystem for Linux (WSL). For anyone on a Mac who does use Homebrew, the equivalent is:

```bash
brew install anthropics/tap/ant
```

After either install, run `ant auth login` to sign in so that code on your computer can call the Claude API as you.